Hosting, domains and professional email come from Hostinger's platform, while interpreting the user's prompt and generating code for ready-to-launch website components falls to Anthropic's Claude. This division of work let Hostinger pair Claude's code generation with infrastructure it already had, so the application did not need to be a whole new build. The hybrid architecture belongs to Hostinger Horizons, the company's AI-powered website and web app builder.